Adaptive thinking lets Claude determine, request by request, whether to think and for how long, and a developer can ask it to think less, for example by ending a user message with `Answer directly without deliberating.` That request carries a cost: on tasks that need reasoning, less thinking can lower the quality of the answer. On Claude Fable 5.2, Claude Sonnet 5.5, and Claude Haiku 5.5, a prompt doesn't reliably reduce thinking, and lowering effort is the route instead.